**Writing a handler for Compliance API activities. When Anthropic reviewers look at our prompts, do we get a periodic summary or something per view?**

You get a record per view. Where Access Transparency (Anthropic's record of its own staff's access, for eligible customers) is enabled, every manual view of your retained covered content by an Anthropic employee or reviewer writes one activity of type `anthropic_access` to your Activity Feed. Covered content means prompts and responses from the Claude Messages API or Claude Code sessions, within the feature's limits. Have your handler treat that type as a human view. Anthropic's automated safety systems process content in a secured pipeline without interactive human access, and that processing never writes `anthropic_access`.